An integration test for a birdwatching research assistant asserts that the usage list has exactly one item per model tried. It passes for plain questions and fails whenever the assistant runs a server tool.

The assertion is the bug. Under server-side fallback, the Claude API beta (header `server-side-fallback-2026-07-01`) that moves a refused request to another model, an attempt that runs server tools puts more than one entry in `usage.iterations`. The list length is therefore no count of models. Every entry has `type`, `model`, `input_tokens`, `output_tokens`, `cache_read_input_tokens` and `cache_creation_input_tokens`, so group by `model` instead. This Python works on the parsed JSON response:

```python
from collections import Counter

output_by_model = Counter()
for entry in resp["usage"]["iterations"]:
    output_by_model[entry["model"]] += entry["output_tokens"]
models_tried = set(output_by_model)
```